To make weather bulletins start the same way every time, a sailing club's app writes the first words of Claude's answer itself and sends them as the final message. After a switch to a Claude 4.6 or later model, the Claude API responds with a 400:

```json
{
  "type": "error",
  "error": {
    "type": "invalid_request_error",
    "message": "This model does not support assistant message prefill. The conversation must end with a user message."
  }
}
```

The technique is called prefill: the last message in the request is a partly written assistant turn. Claude 4.6 and later models do not support it, and neither does Claude Mythos Preview.

The app should drop that assistant message and end on the user's. The required opening can move into system prompt instructions. Where a fixed shape is needed, the other replacements are structured outputs, on models that support it, and `output_config.format`.